When people move up a tier on the Model Context Protocol (MCP) contributor ladder, mentions of those promotions that cite the Governance Working Group's work serve as a measure of its onboarding and mentorship culture. The group's charter asks for at least 3 such mentions. It also asks for the second post in the "State of MCP Community" series. Both belong to the twelve-month success criteria, set for 2027 Q4 on an assumed November 2026 approval.